Arjun owns a home-security installation business and feels that a competitor's website is weak, but he can't say exactly why. The competitive-brief skill in the marketing plugin of Anthropic's knowledge-work-plugins repository supplies a checklist for this, called Messaging Strengths and Vulnerabilities. It assesses each competitor's messaging on five criteria:

- **Clarity**: can a first-time visitor understand what they do in 5 seconds?
- **Differentiation**: is the positioning distinct or generic?
- **Proof**: are claims backed up with evidence?
- **Consistency**: is the messaging consistent across channels?
- **Resonance**: does it address real customer pain points?

Working through these questions turns Arjun's impression into named findings. The site might pass the 5-second test yet offer no evidence, which would count as a strength in clarity and a vulnerability in proof. He starts the analysis by running `/competitive-brief`.